Devon, a backend developer, started building a new workshop agent by making an empty folder and guessing which files it should contain. After twenty minutes of comparing other folders, he still isn't sure he has them all.

Anthropic's agent-sdk-workshop repository includes a template for exactly this. A breakout is a workshop agent built for one use case, and a new one begins by copying the template from the repository root:

```bash
cp -r extend/_template 02-breakouts/my-agent
```

The copy gives Devon the three files every breakout needs: `config.py`, `run.py` and `README.md`. It also contains a `data/` directory, which starts out empty, so he still has to add mock data there himself. Here `my-agent` is the folder name for his new breakout, placed under `02-breakouts`.